**Q: I supervise a law school clinic and I'm trying Anthropic's claude-for-legal legal-clinic plugin. I assumed the intake command clears conflicts of interest on its own. Is that right?**

No. The `/legal-clinic:client-intake` skill surfaces conflicts and flags them for the professor's review, and it does not resolve them. Step 4 tells Claude to follow whatever conflict-check process the clinic's configuration file, `~/.claude/plugins/config/claude-for-legal/legal-clinic/CLAUDE.md`, describes. At minimum, it covers three things: the names of opposing parties, to see whether the clinic represents or has represented them; related parties with whom the student or the clinic might have a conflict; and positional conflicts, meaning the case asks for something that would hurt another clinic client. The instruction reads, "Don't resolve the conflict — surface it."